Retrying safely over an unreliable network was the main goal behind one choice in the experimental tasks design for the Model Context Protocol (MCP). Suppose a client sends a request with task metadata and hears nothing back because of a timeout or a lost connection. It can reconnect if needed and retry with the same task ID. When the first attempt did create the task, the server recognizes the repeated ID and returns an error, so no duplicate appears. SEP-1686 (created 2025-10-20, now a historical record) calls this idempotent task creation and names it the primary benefit of client-generated task IDs.